`egressProxyPacUrl` points Claude Desktop on 3P to a proxy auto-config (PAC) file, and Code sessions can skip the proxy for certain hosts that the file marks `DIRECT`. This works host by host for plugin marketplaces and for four GitHub hosts: `api.github.com`, `codeload.github.com`, `uploads.github.com` and `gist.github.com`. For `github.com` and other subdomains the rule is stricter: the PAC file must return `DIRECT` for that host and for all four of the listed ones.